With a demo due tomorrow, a freelance developer has a folder from a logistics client holding meeting notes, plain text exports and scripts. Nothing shares a format. He needs the quickest way to break all of it into pieces that his Claude API application can retrieve and insert into prompts.

Size-based chunking fits. It is the simplest chunking approach for a RAG (Retrieval Augmented Generation) pipeline: the text is divided into strings of equal length, and each string is one chunk. A 325-character document, for example, might be split into three chunks of roughly 108 characters each. The method is easy to implement and works with any type of document, so the mixed folder needs no special handling per format. He should expect words to be cut off at chunk boundaries, which adding overlap between neighboring chunks helps address.